An account id already recorded in `.github/owner-baseline.json` is never rewritten when the baseline of the anthropics/claude-plugins-community `owner-liveness-sweep` action is updated. The update adds unbaselined live owners and prunes orphaned ones, whose entries are gone from the corpus. It also has a precondition: no `identity_changed` finding (a login resolving to a different GitHub account id than the recorded one) may be present, so the affected entries have to be reviewed beforehand. This additive-only mode is named `refresh`.